**How a few streams can starve other async calls in Java**

An executor with a fixed ceiling on threads has only so many to give. An asynchronous Claude API stream in the Anthropic Java SDK takes one and keeps it from start to finish. If that bounded executor must also start async requests and process responses, several simultaneous streams could leave nothing free, and every other async call waits. To avoid this, never pass one bounded executor to both `streamHandlerExecutor` and `completionExecutor`.